**I assumed that anything I attach to a Claude Science chat is available to the code, wherever it runs. Is that right?**

Almost, with one exception. The files that Claude Science can use depend on where the code runs:

- **Anthropic's cloud (the default):** only files you attach to the chat.
- **Your own computer:** files you attach to the chat, and folders you add.
- **A server, lab machine, or cluster:** files in folders you name, and files you attach to the chat.

The exception is a Mac connected with remote control, one of the ways to connect a machine to Claude Science. Files attached to the chat aren't available on that Mac, so the code there works with files in the folders you name.